A youth soccer league collects tournament entry forms as PDFs. Its developer asks Claude to describe each form in prose, then uses fragile string matching to dig out the team name, age group and coach before calling the league's registration function.

Tool use is a closer match. It can be combined with PDF support on the Claude API so that Claude extracts specific information from a document and uses it as tool inputs. The team name, age group and coach become the inputs to the registration tool, with no paragraph to pick apart.

The form itself goes in a `document` content block of the Messages API request, placed before the text instruction. All active models, `claude-opus-5-6` among them, support PDF processing. Each page arrives as both text and image, so values shown in tables or visual elements can be requested too.